Over many releases, a developer's customer support agent on Claude Opus 4.8 has accumulated a long system prompt, several helper tools, and a layer of checks added to patch old mistakes. She plans to move it to Claude Fable 5 and leave everything else exactly as it is.

A review should come with the move. Claude Fable 5 has several behavioral differences from Claude Opus 4.8 that might require updates to prompts or to scaffolding, meaning the code and tooling wrapped around the model. Longer turns are one example: hard requests can run for many minutes at higher effort settings. The capability gains are also a good reason to re-evaluate which instructions, tools, and guardrails are still needed. In practice, she goes through each prompt rule, helper tool, and check, and asks whether Claude Fable 5 still requires it.